An app that needs to list an event's exhibitors, fetch a single exhibitor or read the sponsor tiers in Zoom Events calls the List exhibitors, Get an exhibitor and List sponsor tiers APIs. According to `classic-scopes.md`, the reference file in the Zoom plugin from the anthropics/knowledge-work-plugins repository, these three viewing calls fall under the classic OAuth scope `zoom_events_exhibitors:read:admin`.